# How to add an MCP tunnel connector with Tunnel OAuth configuration

These steps are for an Owner of a Claude Enterprise organization whose MCP server is reached through an MCP tunnel and whose OAuth authorization server already has a tunnel route. **Tunnel OAuth configuration** is the connector setting that stores the sign-in URLs.

Before you start, obtain the connector URL (the MCP server's tunnel hostname followed by its path), the authentication settings to choose, any OAuth client ID, and values for Issuer, Authorization endpoint, Token endpoint, Registration endpoint (optional) and Requested scopes. Confirm that every endpoint path, such as `/oauth/token`, is the same as in the authorization server's metadata.

1. If this MCP server already has a connector, remove it in **Organization settings > Connectors**. Each member has to connect again afterward.
2. In claude.ai, open **Organization settings > Connectors**, click **Add** or **Add connector**, and pick the custom connector option. Choose **Web** if a type is requested.
3. Enter the connector URL, check or type the name, and choose the authentication settings.
4. Open **Advanced** if the dialog shows it. With OAuth selected as the **Sign-in method**, switch on **Tunnel OAuth configuration** under **OAuth client**.
5. Fill in the values and any client ID. Requested scopes are separated by spaces, as in `openid docs:read docs:write offline_access`. Keep `offline_access` in the list when the authorization server's metadata includes it, because that keeps members connected.
6. Reread everything, click **Add**, and verify the sign-in.

The values are fixed once the connector is added. Fixing a mistake means removing the connector and adding it again.